To help Claude find its way around the company's codebase, Zapier was creating internal servers based on the Model Context Protocol (MCP). It was also building tools for individual teams, in areas such as design and developer experience, while more sophisticated customer-facing agents powered by Claude were still at the exploration stage. Anthropic's case study describes this work when discussing Zapier's MCP platform strategy.